Sales and support teams are the stated audience for a Claude marketplace plugin that works with a TimelinesAI WhatsApp Business API inbox. Members of such teams can use it from Claude to reply to chats, send approved templates and label conversations. IniTech Software (TimelinesAI) makes this plugin, which is named Business API Inbox for WhatsApp.